**Q: Why would a comps table bother with quartiles? Isn't a median enough?**

Anthropic's comps-analysis skill, in the financial-services repository, says quartiles show more than the mean or median alone. Quartiles split a peer group's values into four parts, and the skill attaches a reading to three points. The 75th percentile is where "premium" companies trade, the median is the typical market valuation, and the 25th percentile is "discount" territory. According to the skill, this helps answer the question "Is our target company trading rich or cheap vs. peers?" in a comparable company analysis.